`inference_geo`, placed inside the `model` override of a Claude Managed Agents session (beta), pins the geography that serves the session's model requests. Since a `model` override replaces the agent's model object completely, leaving `inference_geo` out clears any pin the agent had, and the session then follows the workspace's `default_inference_geo`. At session creation, the overridden value is checked against the workspace's `allowed_inference_geos`.